**Q: Reading through a session's history, I found what looks like an OAuth access token inside a tool result. How could it get there?**

The MCP server may have put it there. Under workload authorization grants (beta), a self-hosted Claude Managed Agents server gets an access token for each agent, and the MCP server receives it. From then on, the MCP server is able to use the token, hand it to someone else, or write it into a tool result. Tool results join the session history, which is how a token can show up in what you were reading. The safeguard is your choice of servers: list an MCP server only when you trust whoever operates it.